A developer writing a reusable admin tool for several client companies had hard-coded a dollar sign and the words "this month" next to every spending figure. A reviewer asked what happens for an organization billed in another currency or for a daily cap. The Claude API's `SpendSummary` object, returned under `spend_summary` by the Deny Spend Limit Increase Request endpoint, answers both questions itself. Its `currency` field is the ISO 4217 code of the organization's billing currency, such as `"USD"`, and it is the unit for `amount` (the effective limit) and `period_to_date_spend` (spend so far). Both figures are in that currency's minor unit. Its `period` field names the period the row's limit and spend are reported for: `"daily"`, `"weekly"` or `"monthly"`. The tool should build its labels from these two fields.